**`claude_code_managed_settings_version` and `organization_instructions_configured`**

These two entries in the Claude Compliance API response of `GET /v1/compliance/organizations/{organization_id}/settings` describe content without returning it. `claude_code_managed_settings_version` is an integer holding the version number of the organization's Claude Code managed settings (admin setting "Managed settings"). `organization_instructions_configured` is a Boolean that says whether the organization has saved instructions for Claude that apply to every member (admin setting "Organization instructions"). The managed settings themselves are not in the response, and neither are the instructions.